Rows in a table from Anthropic's build-dashboard skill first appear in their original, unsorted order. No column is active at that point, since the sort state is initialized as follows and the table is drawn with `render(data)`:

```javascript
let sortCol = null;
let sortDir = 'desc';
```

Later sorts leave the underlying data order untouched, because `[...data].sort(...)` operates on a copy. Values are compared using `<` and `>`, with the result negated for descending order. In the data plugin of anthropics/knowledge-work-plugins, the function holding this sort is `sortTable`.